**`max_tokens` is shared between thinking and the reply on Claude Opus 5.6**

`max_tokens` in a Messages API request (`maxTokens` in the Java and PHP SDKs, `MaxTokens` in C# and Go) is one allowance, and Claude Opus 5.6 draws its thinking tokens from it. That matters for code written for Claude Sonnet 5.5 with `thinking: {"type": "between_tools"}`, a mode that turns off up-front thinking. Claude Opus 5.6 always has thinking on, so raise the limit when porting such a request. A value of `"max_tokens": 4096` can become `"max_tokens": 16000`, for example.